**When a newer Mythos model ignores earlier reasoning**

A conversation switched to Claude Mythos 5.2 or Claude Mythos 5.1 may continue without its earlier thinking blocks, even though the previous model was also a Mythos model. Check which one it was. Mythos 5.2 and Mythos 5.1 read blocks from Claude Mythos 5, but only a move to Claude Fable 5 or Claude Mythos 5 keeps the reasoning produced by Claude Mythos Preview.